**Briefing: Rocket Money's Rowan, a financial agent built on Claude**

*The company.* Rocket Money is a personal finance app that millions of people use to track spending, cancel subscriptions, negotiate bills, and automate savings.

*The product.* Rowan is Rocket Money's financial agent. Users reach it by text message, ask a question in plain language, and Rowan does the work. It runs in production on Claude through Amazon Bedrock.

*The reason for building it.* Rocket Money already had the machinery for helping people manage money, but the value depended on users doing the work themselves inside an app. A large share of people who want to manage money well lack the time, aptitude, or interest to do that. Aaron Dignan, VP of Product & AI, observed that the most successful people have a financial expert looking after their accounts and asked, "What would it mean to put that in everyone's pocket?" Chase Adams, VP of AI Engineering, stated the design constraint: "I don't want to make anyone open a dashboard or read a graph."

*The model choice.* Dignan and Adams came to Rocket Money after years building an AI automation platform together, where they wrote integrations for every major model. In their own internal tests across models for Rowan, Claude's approach to agentic engineering kept producing the highest quality output and reliability. Adams was convinced by Opus 4.5, which could complete complex tasks in a single pass.

*The reliability record.* Rocket Money reported near-zero hallucinations across Rowan's beta. According to Adams, the team had seen no meaningful hallucination patterns with beta users so far, and suspected cases usually turned out to be a data problem rather than the model making something up.